# Design note: how Claude Tag limits an Amplitude key pair to reads

Amplitude offers no read-only option for a key pair. The project API key and secret key that run a retention query can also call Amplitude's write and user-deletion endpoints. For the Claude Tag Amplitude connector, the limit is therefore set on the saved credential in Claude Tag.

Two rules on the credential define it. The first is the `/api/` path prefix, which the credential has from creation. It covers Amplitude's REST APIs and keeps the pair off the rest of `amplitude.com`. The second is the method restriction, which an admin adds: on the bundle's page, open the Amplitude row's menu under **What's in it**, click **Edit**, clear **All methods** under **Methods** in the **Edit connection** dialog, select `GET`, and click **Save**.

The Agent Proxy enforces both rules. It injects the credential at the network boundary, outside the sandbox, and once the restriction is in place it attaches the pair only to `GET` requests under `/api/`. A write or a user-deletion call doesn't match the credential, never receives the keys, and can't authenticate to Amplitude.

Order matters, because a saved credential starts out working with every HTTP method. The first Amplitude credential added on the **Claude's connectors** tab goes live in every workspace and channel on save, before any restriction exists. A new bundle, created with **Add** at **Organization settings > Claude Tag > Bundles**, avoids that gap: it applies nowhere until places are added, so the restriction can come first.

Read access remains broad. It covers everything those APIs return for the project, including raw event export and individual users' event streams. The connector belongs only in channels whose members may see that data.